A chemistry teacher gets uneasy when his juniors go quiet in the first minutes of class, and he tends to fill the pause by talking. Anthropic's `k12-lesson-plan-creation` skill treats that quiet differently. In its grades 9–12 science lessons, the opening phase is called Launch Phenomenon and lasts 5–10 minutes.

Students meet a complex observable phenomenon that is socially or scientifically relevant. Each student then writes an initial mechanistic explanation, meaning an account of how and why it happens, and does so independently. The skill's wording is "silence is productive." The teacher posts the unit driving question and connects the day to the explanatory model the unit is developing, asking what piece of the big puzzle this lesson investigates. The writing matters later, because students return to it in the lesson's Formative Check.